**Session budget and deployment budget**

A session budget in Claude Managed Agents (beta) is a cap on spend, measured at public list prices. When the cap is reached, the session and each of its threads pause. Requests already in progress can complete, and their tool calls still run, so the final spend can end up above the cap. A deployment budget is the same kind of cap, applied individually to each session that the deployment starts.